Having the API discard mismatched thinking blocks on Claude Opus 5.6, so that an edited conversation avoids the prefix check's 400 error, takes two additions to every request left in that conversation. First comes a beta header:

```text
anthropic-beta: thinking-binding-controls-2026-08-01
```

Second, `block_binding` goes into the `thinking` field, where it sits beside any `display` value:

```json
{
  "thinking": {
    "type": "adaptive",
    "block_binding": { "prefix_mismatch_behavior": "drop_block" }
  }
}
```

Reasoning in the discarded blocks is lost and output tokens may go up, so use `"drop_block"` only as an interim fix.